**What's the exact feature name for OTel in the `anthropic` crate? I guessed plain `opentelemetry`.**

The name has a suffix: `opentelemetry-0_33`, with a hyphen before the `0` and an underscore between `0` and `33`. In the Anthropic Rust SDK (beta), OpenTelemetry spans require that Cargo feature:

```bash
cargo add anthropic --features opentelemetry-0_33
```

Once it is on, the SDK emits a span for each request. The spans go to the OpenTelemetry tracer provider that your application registers, so registering a provider remains your job. For the setup, look at the `telemetry` entry in the reference at https://docs.rs/anthropic.